**Converting a filtered listing into an activity poll**

Suppose a working request lists one user's remote sessions since June through the Claude Compliance API (Claude Enterprise), using `user_ids[]` and `created_at.gte`. Turning it into a poll for recent activity means dropping both filters, and `project_ids[]` would have to go as well; leaving any in place triggers a 400. Only `organization_ids[]` may stay. Adding `updated_at.gte` without changing the sort is rejected with the same status. The parameter that enables time-of-activity filters is `order_by=updated_at`, and such calls are throttled under a separate rate limit.